Who started a course, and who finished it? For Claude Academy courses, a Claude Enterprise organization gained a programmatic way to answer on December 21, 2026, through an Admin API endpoint that reads course participation and completion by member. Organizations with HIPAA readiness enabled can't use it. For the others, the credential is an Enterprise Admin API key, and the scope it needs is `read:academy`.